**Q: We never set up an outputs folder when we configured Claude for Legal's privacy plugin. Can we still get anything out of the policy monitor?**

You can use one of its two modes. The `policy-monitor` skill in the `privacy-legal` plugin of Anthropic's claude-for-legal repository offers a weekly sweep for policy drift and a direct-query mode for a proposed new practice. The sweep crawls outputs looking for practice drift, and it works only if an outputs folder has been configured, which is done during setup. Direct-query mode has no such requirement and works without the folder. Both are reached through the same command:

```
/privacy-legal:policy-monitor
```

If you want the sweep, you can re-run setup with `/privacy-legal:cold-start-interview` and set the folder there.